The report-only-systems rules in Anthropic's Claude for Financial Advisors plugin limit what a current value can be taken to mean. They concern portfolio systems that can look up a current value and run reports but return no structured holdings. The rules state that a current value is not holdings, performance, allocation, drift, gains, fees or flows, and that none of those is ever inferred from the current value or from a report.